Lumnia, the Claude marketplace plugin for drafting legal requests and comparing law firms' proposals, ships with two components. The first is a connector, also named Lumnia, that connects to `mcp.lumnia.com`. The second is `lumnia-requests`, which is intended for cases where a user wants outside legal help or asks about their Lumnia requests.